A property-management startup connects its maintenance agent to a building-access service with a key that can unlock any door. The agent only needs to read schedules. The developer looks through the agent's security settings for a way to make the key read-only and finds none.

Claude Managed Agents (beta) security settings do not limit what a key is permitted to do. Permissions have to be restricted at the service that issued the key, so here the developer narrows them at the building-access service.

The settings have further boundaries. They do not secure your custom tools, your MCP servers, or your self-hosted infrastructure. If the startup writes a custom tool for dispatching plumbers, runs an MCP server for tenant requests, or hosts infrastructure itself, the team has to secure each of those pieces by its own means.